**List External Keys on Claude Platform on AWS**

On Claude Platform on AWS, the beta List External Keys endpoint is reached at a regional host, `aws-external-anthropic.$AWS_REGION.api.aws`, and the request is signed with AWS SigV4. The curl call supplies AWS credentials through `--user`, a session token in `x-amz-security-token` and a workspace ID in `anthropic-workspace-id`.

```bash
curl https://aws-external-anthropic.$AWS_REGION.api.aws/v1/organizations/external_keys \
    -H 'anthropic-version: 2026-10-21' \
    --aws-sigv4 "aws:amz:$AWS_REGION:aws-external-anthropic" \
    --user "$AWS_ACCESS_KEY_ID:$AWS_SECRET_ACCESS_KEY" \
    -H "x-amz-security-token: $AWS_SESSION_TOKEN" \
    -H "anthropic-workspace-id: $ANTHROPIC_AWS_WORKSPACE_ID"
```